Filesystem hooks and programmatic hooks are the two ways to define hooks in the Claude Agent SDK, and they run side by side. Filesystem hooks are shell commands defined in `settings.json`. They load when `settingSources` (`setting_sources` in Python) includes the relevant source, and they are the same hooks configured for interactive Claude Code sessions. Programmatic hooks are callback functions passed directly to `query()`. They execute in the application's own process and can return structured decisions.